An outbound manager notices that her reps seem to send each prospect to two places, once into an outreach sequence and once into the CRM, and she worries that her count of sequence enrollments is inflated. The roi-attribution skill in the Common Room plugin separates these destinations by name.

To see which destination names are in use, the skill queries `actions` by `["sepDestination"]` with `repMetrics: ["recordsAddedToSep"]` in `commonroom_query_analytics`. Destinations named `addTo…Sequence` are sequences. Those named `exportTo…` and `create…Prospect` are CRM or record creation, which is often sent alongside the sequence. For that reason the skill counts sequences only, unless the user says otherwise. If the manager does want the CRM exports included, she can say so.